Priya runs analytics operations at a logistics firm. Her analysts export query results from BigQuery to spreadsheets and paste them into Claude Desktop, which the company deploys on third-party inference. She wants Claude to reach the warehouse itself so the copying can stop.

Google's remote MCP servers cover this. They are Google-hosted servers through which Claude Desktop on third-party inference can work with an organization's BigQuery data and other Google data. The BigQuery server's address is `https://bigquery.googleapis.com/mcp`.

An administrator does the setup. Priya's admin creates an OAuth client in the company's own Google Cloud project, then adds the BigQuery server in the Enterprise Admin Console with that client's credentials. Each analyst then connects from Claude Desktop and approves Google's consent screen in the browser.